The workspace named in `ANTHROPIC_WORKSPACE_ID` becomes the scope of the token that a Workload Identity Federation (WIF) exchange mints on Claude Platform. The scope is applied during the exchange itself. Moving a workload from one workspace to another therefore requires a new token exchange with the other workspace's `wrkspc_...` ID. The Anthropic SDK reads this variable, whereas the `ant` CLI without a profile does not pass it into the exchange.